`IZoomVideoSDKVirtualAudioMic` is the Zoom Video SDK for Linux interface for injecting audio into a session. An implementation keeps the `IZoomVideoSDKAudioSender*` delivered to `onMicInitialize` and uses it in `onMicStartSend` to send PCM audio. The mic is assigned to `session_context.virtualAudioMic` before joining. In the Zoom plugin's example, the third argument to `Send`, the sample rate, is 32000.

```cpp
class MyMic : public IZoomVideoSDKVirtualAudioMic {
    IZoomVideoSDKAudioSender* sender_;

    void onMicInitialize(IZoomVideoSDKAudioSender* sender) override {
        sender_ = sender;
    }

    void onMicStartSend() override {
        char* audioData = LoadPCMAudio();
        sender_->Send(audioData, length, 32000);
    }
};

session_context.virtualAudioMic = new MyMic();
```